**Q: `doctor` fails its login check in my Agent Proxy pod. I set a numeric user ID for the pod. Isn't that enough?**

A user ID alone isn't enough. The container image for Claude Code's self-hosted Agent Proxy (public beta) must have an account entry for the user ID that the proxy runs as. Without that entry, the proxy's `doctor` command fails its login check.

Create the account when you build the image. The example Dockerfile adds a user with a group of its own and then switches to it:

```dockerfile
RUN useradd --uid 10001 --user-group --create-home --home-dir /var/lib/agent-proxy agent-proxy
USER 10001:10001
```

The example Kubernetes Deployment runs the pod with the same ID, using `runAsUser: 10001` and `runAsGroup: 10001`.